A help desk technician named Tunde is setting up a new laptop for an accountant. He configures Claude Desktop on third-party (3P) to use the firm's LLM gateway, clicks **Test connection**, sees it pass, and hands the machine over. Ten minutes later the accountant calls: her session failed with `No required SSL certificate was sent`. A colleague on another new laptop sees `Unable to connect to API (EPROTO)`.

Both messages can have the same cause. Sessions can fail with either one when the gateway requires a client certificate, which the device presents to the gateway, and Claude Code has none. This can happen even if **Test connection** passes, so the passing test didn't rule the problem out. The fix is on the device: Tunde sets up a client certificate on each laptop.